An operations lead at a tutoring agency reviews every tool an integration exposes before approving it. She expects invoices and reports, and she wants to see what else is there, especially anything touching payments, keys or the workspace itself.

The BillingMart plugin in the Claude marketplace lists several such tools for its MCP server: `charge_saved_method`, `activate_live_gateway`, `billing_status`, `ai_credits_status`, `automation_upcoming`, `create_api_key` and `cancel_workspace_deletion`. Two conditions from BillingMart's listing matter for her review. Each tool operates within the connected user's existing access rights. Actions that send communications or move money become requests for human approval in BillingMart. The server also supports sandbox workspaces, so she can test without affecting live customers.